Every other Thursday, the owner of a landscaping company reads through fourteen crew timesheets by eye before payday. She has twice missed a mistyped number of hours and wants a second check.

The payroll-prep skill in the Claude Small Business plugin fits this job. A skill is a set of instructions that Claude follows for one task, and payroll-prep checks timesheets, flags whatever looks off, and gets payroll ready. Submitting the run remains her step. By default the skill reads from Gusto, Intuit QuickBooks, MYOB, NetSuite, Notion, Xero and Zoho Books.

The plugin needs a Pro, Max, Ultra, Team or Enterprise plan. In Claude on the web or the desktop app, she selects Customize, then Plugins, opens Discover, selects Small Business, then Add, and connects her tools when asked. Afterward she types `/` and picks payroll-prep, or writes "check the timesheets and get payroll ready."